Good results in English say little for certain about an application's Yoruba output. On zero-shot Global-MMLU, with adaptive thinking at `max` effort, Claude Haiku 5.5 reaches 98.1% of its own English score in Spanish but 87.0% in Yoruba. To learn how an application fares, decide what success looks like, then measure output language by language using general evaluation methods. On Claude Platform this practice is covered under "Define success criteria and build evaluations."